A user who has not selected a working folder for a Claude Cowork session gets a warning and a pause before any brand content is written. Claude is instructed to verify the folder first, ahead of loading guidelines and ahead of handling the request itself, and to hold until the user confirms when the folder is missing. That check is the required opening step of `/brand-voice:enforce-voice`, a command in the Brand Voice plugin from Tribe AI.